# Decision record: keep line numbers in our Claude text editor `view` results

**Context.** Our service executes calls from Claude's text editor tool (`str_replace_based_edit_tool`). When Claude sends the `view` command, we reply with a `tool_result` block, the content block that returns a tool's output. A teammate proposed returning raw file text with no line prefixes.

**What the platform allows.** Either format is acceptable, because line numbers are not required. The reply needs `"type": "tool_result"`, a `tool_use_id` equal to the `id` on Claude's request, and the file's text as a `content` string:

```python
{
    "type": "tool_result",
    "tool_use_id": "toolu_01A09q90qw90lq917835lq9",
    "content": '1: def is_prime(n):\n2:     """Check if a number is prime."""\n3:     if n <= 1:',
}
```

**What depends on the prefixes.** Two parameters address a file by line, and prepended numbers are essential for using either one successfully.

- `view_range` is an optional pair of integers, a start line and an end line, that narrows a `view` to part of a file. Leaving it out reads the entire file.
- `insert_line` tells the `insert` command the line after which `insert_text` goes. Unlike `str_replace`, which finds its target through the exact text in `old_str`, `insert` has no string to match, so the number is its only way to specify a location.

**Decision.** File views keep the `1: `, `2: ` prefixes, since our users ask for additions at precise places and for closer looks at specific sections.

**Scope.** `view_range` applies to files only. A request such as `{"command": "view", "path": "src/"}` is answered with a listing of the directory's contents.